Return, the key labeled Enter on Windows keyboards, moves into the selected object's controls in Claude Docs. Two conditions apply to this shortcut: an object has to be selected, and the doc has to be one you can edit. It is listed among the block shortcuts and needs no modifier key on either Mac or Windows.